**Checking versions, shares and installation settings of plugins**

An auditor of Claude Enterprise plugins may want version lists, a version's files, shares, installation settings, and the plugins and marketplaces themselves. The Compliance API doesn't include this data. Even so, its credential works: with the Compliance API turned on, a Compliance Access Key scoped with `read:compliance_org_data` makes these reads directly. Plan request volume around the Admin API's rate limits rather than the Compliance API's, because the endpoints belong to the Admin API's Plugins API.